**Glossary for Anthropic's one-change prompt cache test on the Claude Messages API**

Each term below is explained through what Anthropic measured in October 2026.

**One-change test.** On October 20, 2026, Anthropic cached a conversation of about 101,000 tokens and resent it with a single modification. The requests used no tools, adaptive thinking, each model's default effort, the 5-minute cache, a cache breakpoint on the system prompt, and automatic caching. The models were Claude Fable 5.1, Claude Opus 5.5, Claude Sonnet 5.5, and Claude Haiku 5.5, and two conversations per model agreed.

**Unchanged request.** This baseline was a byte-for-byte repeat of an earlier request. Every token came from the cache and none was written. Appending a fresh turn of about 25 tokens adds under $0.001 to the prompt side.

**Top-level effort change.** Effort is a setting that trades cost for intelligence, and this change alters it at the top level of the request. Only the 20,000-token system prompt was read afterward, and the other 81,000 tokens were written. The switch was to `low` on Claude Fable 5.1 and Claude Sonnet 5.5, and to `high` on Claude Opus 5.5 and Claude Haiku 5.5.

**Per-message effort change.** Here effort changes at the message level. The token counts matched the baseline, with 101,000 read and zero written.

**First-time beta header.** A conversation's first per-message effort change may bring a beta header that earlier requests lacked. On October 21, 2026, a request adding such a header read everything the previous request had cached, in all 54 trials. Those conversations had one-word replies and held 5,000 tokens on all four models, or 100,000 tokens on all but Claude Fable 5.1. A system message sent without any beta header did the same in all 15 trials.